When an agent without context management outgrows its window, the Claude API rejects the next request and the task halts partway through. The Claude Cookbook's March 20, 2026 notebook on context engineering places that wall at 200K tokens for earlier Claude models, those lacking the 1M-token window that Claude Opus 4.6 and Claude Sonnet 4.6 have. That hard stop is the 200K context window limit.